**Opting in to the text watermark**

*Q: I went looking for a flag or header that switches on Claude's AI-text marking and found nothing. Did I miss it? And does my response parser need an update?*

You missed nothing. Text from supported Claude models carries Anthropic's text watermark without changes to your requests, and your response handling can stay as it is.

One group of developers has work to do: those who rely on the watermark and also set the sampling parameters `temperature`, `top_p`, or `top_k`. On Claude Opus 4.6, Claude Sonnet 4.6, Claude Opus 4.5, Claude Sonnet 4.5, Claude Haiku 4.5, and Claude Opus 3 (model access on request), omit all three, because a non-default value for any of them means the output might not carry the watermark.